# Worked Example: A Draft-Then-Publish Agent (Python, Claude Opus 5.5)

An editorial agent on the Claude API may edit an article until a person approves it. After approval it may publish but no longer edit. Mid-conversation tool changes (beta) handle this switch without touching `tools`, so the cached prompt prefix survives. The requests carry the beta header `mid-conversation-tool-changes-2026-07-01`, and the Python SDK types the blocks on `client.beta.messages`. Claude Opus 5.5 supports the feature, while Claude Sonnet 5 does not.

**Step 1: declare both tools.** The publishing tool gets `"defer_loading": True` next to its `name`, `description` and `input_schema`. The request knows about a deferred tool, but the tool stays out of the model's context until a `tool_addition` block surfaces it.

```python
tools = [
    {"name": "edit_draft", "description": "Edit the article draft",
     "input_schema": {"type": "object", "properties": {"text": {"type": "string"}}}},
    {"name": "publish_article", "description": "Publish the approved article",
     "input_schema": {"type": "object", "properties": {"slug": {"type": "string"}}},
     "defer_loading": True},
]
```

**Step 2: surface the hidden tool on approval.** Tool changes are content blocks on a system-role message appended to `messages[]`. A `tool_reference` names a tool, and a tool added this way must already appear in `tools[]`.

```python
messages.append({"role": "system", "content": [
    {"type": "tool_addition", "tool": {"type": "tool_reference", "name": "publish_article"}},
]})
```

**Step 3: withdraw the editing tool.** A removal has a placement rule: its message must come immediately before an assistant message or be the last entry in `messages`. Appending it just before the request is sent satisfies the rule.

```python
messages.append({"role": "system", "content": [
    {"type": "tool_removal", "tool": {"type": "tool_reference", "name": "edit_draft"}},
]})
```

The `tools` list is sent unchanged in every request of the conversation.